Pressing "Share" in a document gives others access to it, and pressing "Archive" in Gmail takes messages out of the inbox. An assistant that acts on web pages has to both spot such controls and grasp their effects. These two abilities are called visual intelligence and contextual understanding in Claude in Chrome, the extension available on paid plans in the Chrome browser. The first covers recognizing forms, buttons, content areas and navigation menus, and the second covers knowing their purpose.